**`stop_details.resumption` on a refusal (beta Messages API)**

In a refusal from Claude's beta Messages API (`POST /v1/messages`), `stop_details.resumption` says whether another model can take over the turn with a token. Its type is `BetaRefusalStopDetailsResumption`, and it is `null` when the request does not enable `resumption`. Whenever the field is set, two neighboring fields in the same refusal, `fallback_credit_token` and `fallback_has_prefill_claim`, are both `null`.